**A resume loop that assumes too much**

Code that reads the token whenever output was cut short relies on something the Claude API doesn't promise. In the Resumable Messages beta, a stop at the output limit, at the server timeout or at `pause_turn` may leave nothing to resume with, and an exceeded context window (`model_context_window_exceeded`) also takes the no-token path. In Python, on parsed JSON:

```python
if response["stop_reason"] in ("max_tokens", "server_timeout", "pause_turn"):
    can_resume = response["stop_details"]["resumption"]["type"] == "available"
```

When `can_resume` is false, `stop_details.resumption` shows another type, such as `unavailable`.